# Subscriptions and credits when a personal Claude account migrates

Moving a personal Claude account into a Team or Enterprise organization affects billing differently depending on where the Pro, Max, or Ultra plan was bought.

A subscription bought directly from Anthropic, not through a mobile app, is canceled automatically as part of the move. The unused time comes back as a prorated refund, issued about 24 hours after the cancellation. Depending on the bank, several more business days can pass before it shows on a statement.

With the Google Play Store, Anthropic asks Google Play to cancel the plan and refund the unused time. Such refunds usually take one to two weeks. The subscriber should look in Google Play afterward and cancel there if the plan is still active.

The Apple App Store is the exception. Apple doesn't allow third-party cancellation, so Anthropic can neither cancel nor refund the plan. The subscriber cancels it in Apple ID settings and asks Apple for any refund. Otherwise Apple keeps charging, even after the personal account closes.

Purchased credits also depend on the place of purchase: those bought directly from Anthropic are refunded, and those bought in the mobile apps aren't.

Monthly API credits claimed on a Max or Ultra plan are a separate matter, and new ones stop with either kind of destination. A move to a Team organization ends the link between the plan and the Console organization; a Team Owner or Primary Owner can claim the team's credits once the Team plan has been active for seven days. After a move to Enterprise, credits already held stay usable until they expire, but Enterprise plans aren't eligible for monthly API credits.